**Q: I've written an agent for my Claude Code plugin, and I want it to get picked up when it should. Has Anthropic published anything on wording the triggers?**

Yes. The plugin-dev plugin, in Anthropic's anthropics/claude-plugins-official repository on GitHub, has an agent-development skill, and one of that skill's reference files is `triggering-examples.md`, titled "Agent Triggering: Best Practices". It describes itself as a "complete guide to writing trigger descriptions that cause an agent to be dispatched reliably." The full path is `plugins/plugin-dev/skills/agent-development/references/triggering-examples.md`. It covers where trigger text lives in an agent file, how to format it, which kinds of trigger to cover and how many scenarios to write, and it includes templates such as a code review agent.